At an investment committee meeting, someone asks Omar how much his share price would move if his assumptions were slightly off. He has only one number.

The valuation reference of the initiating-coverage skill in Anthropic's financial-services repository says always to perform sensitivity analysis on key Discounted Cash Flow variables. It lists four: a two-way table of WACC (weighted average cost of capital) versus terminal growth rate; Base, Bull and Bear revenue growth scenarios; margin assumptions as operating leverage scenarios; and terminal multiple sensitivity if the exit multiple method is used. Its example table shows the spread:

```
           Terminal Growth Rate
WACC      2.0%    2.5%    3.0%
8.0%      $45     $48     $52
9.0%      $40     $43     $46
10.0%     $36     $39     $41
```

In that example the value runs from $36 to $52, the kind of range Omar can bring next time.